**First day with Claude Managed Agents in Go. How much do I have to write to define a simple coding agent?**

Anthropic's minimal agent sets four fields of `anthropic.BetaAgentNewParams` and passes them to `client.Beta.Agents.New`:

```go
agent, err := client.Beta.Agents.New(ctx, anthropic.BetaAgentNewParams{
    Name:   "Coding Assistant",
    Model:  anthropic.BetaManagedAgentsModelConfigParams{ID: "claude-opus-5-6"},
    System: anthropic.String("You are a helpful coding assistant."),
    Tools:  tools, // []anthropic.BetaAgentNewParamsToolUnion
})
if err != nil {
    panic(err)
}
```

`Name` is a plain string. `Model` is a config struct, with the model name in its `ID`. `System`, the system prompt, is wrapped in `anthropic.String(...)`. `Tools` is a slice of `anthropic.BetaAgentNewParamsToolUnion`, which you build beforehand as `tools` here. Make this call once during setup, not in the request path, and save `agent.ID` for later sessions.